**Letting a Claude Code self-hosted runner keep serving sessions after SIGTERM**

An operator may want a Claude Code self-hosted runner to go on serving attached sessions for a while after a SIGTERM termination signal arrives. Claude Code 2.1.238, released August 20, 2026, added a way to do that with a time limit set in minutes. When the limit runs out, anything remaining is parked and the process exits. The option that sets the limit is `--defer-shutdown-max-min`:

```
claude self-hosted-runner --defer-shutdown-max-min <minutes>
```